**Q: Using the Zoom plugin's `RecordingManager` on Windows, I made a fresh instance and called `PauseRecording()`, and it returned false without printing anything. What's going on?**

The class in that Zoom Video SDK cloud recording example (Anthropic's knowledge-work-plugins repository) starts with its recording helper, `m_recordingHelper`, set to `nullptr`. `PauseRecording()` and `ResumeRecording()` simply return false when no helper has been obtained:

```cpp
if (!m_recordingHelper) return false;
```

`StopRecording()` behaves differently, because it fetches the helper itself if it is not yet held:

```cpp
if (!m_recordingHelper) {
    m_recordingHelper = m_sdk->getRecordingHelper();
}
```

It returns false at that stage only if the helper is still null afterwards. `CanStartRecording()`, which `StartRecording()` calls first, also fetches the helper.